Anthropic's Claude Opus guide "Using LLMs to secure source code" (May 27, 2026) advises having the model write out its answer to each severity question, such as reachability and preconditions, before it assigns a severity. Going through the evidence first keeps it from anchoring on the bug class ("SQL injection, so critical") and inflating the rating to match. The guide gives starting thresholds to adjust to each system. Zero preconditions with unauthenticated remote access is critical or high. One or two preconditions, or an authenticated path, is medium. Three or more, or local-only, is low.